A warehouse manager wants Claude to look up shipments in an internal inventory service, and her first idea is to paste the service's API key into the Slack conversation. The company's administrator would rather Claude never see the key.

A credential in a Claude Tag bundle solves this. It lets Claude call a service without seeing the secret, because Agent Proxy adds the secret to Claude's requests to the hosts that the administrator lists. The administrator can add it with the Claude Tag API, which is in beta for organizations on a Claude Enterprise plan.

Hiding the secret doesn't restrict who benefits from it. Anyone who can work with Claude where the bundle applies can have Claude use the credential, so the inventory key should carry only the access that Claude needs.